**Q: Does the HTML version of the close replace the Excel packet?**

No. Anthropic's Small Business plugin includes a skill called close-month, which has Claude render the merged month-end close as a single HTML artifact. That artifact is an addition to the chat recap and the packet files, and the skill's wording is "never instead of them." You still get the recap paragraph in chat and the close packet files, which include the XLSX workbook and the one-page PDF from the reconciliation step. The HTML page follows the plugin's house artifact style, which the skill points to at the relative path `../../shared/artifact-style.md`.